The Intuit QuickBooks plugin in Claude leaves the user in control of when Claude asks before making changes in QuickBooks. Some settings let Claude make changes without asking. Anthropic notes both points in the Claude changelog entry for the plugin, which is used for categorizing transactions, reconciling accounts and managing bills in QuickBooks.